`CLAUDE_CODE_USE_BEDROCK` and `CLAUDE_CODE_USE_VERTEX` are the environment variables for running Claude Code in the terminal through a cloud provider. The first is for Amazon Bedrock:

```
export CLAUDE_CODE_USE_BEDROCK=1
```

The second is for Google Vertex AI:

```
export CLAUDE_CODE_USE_VERTEX=1
```

Setting the variable is only the first step. A Bedrock user then configures AWS credentials, a Vertex AI user configures GCP credentials, and either one finishes by running `claude`.